Will the number measured before sending always match what Claude uses once the message is created? Not in every case. The actual input token figure might be off from the advance measurement by a small amount. Code that expects exact equality between the two can therefore see a mismatch. The reason is that the count from the Claude API's token counting endpoint, `messages/count_tokens`, is an estimate.